"Best practices for prompt engineering for 2026" is an article that Anthropic published on claude.com on November 10, 2025. It collected prompting practices from the team behind Claude and arranged them by difficulty. The opening part covered simple core habits that a reader could adopt the same day, and the later part scaled up to advanced methods meant for complex projects. The article was filed under the Claude apps product and carried a listed reading time of 20 minutes.